**Self-test: where Claude's fast mode runs and how it is switched on**

Fast mode makes supported Claude models generate output tokens faster, at premium pricing. Try each question before reading its answer.

**1. Name the platforms that offer fast mode.**
There are four: the Claude API, Claude Models on Google Cloud (Anthropic managed), Claude Models on Google Cloud (Google managed) and Microsoft Foundry. Status varies by model and platform, so confirm the specific pairing.

**2. For which model is fast mode in research preview?**
Claude Opus 5. Fast mode is available for Claude Fable 5.2, Claude Mythos 5.2 and Claude Opus 5.5.

**3. A team wants fast mode with Claude Opus 5.6. Where is it available?**
On the two Google Cloud offerings: Claude Models on Google Cloud (Anthropic managed) and Claude Models on Google Cloud (Google managed).

**4. True or false: every fast mode request needs a beta header.**
False. Only some models need `fast-mode-2026-02-01` in Messages API requests. Check the requirement for the chosen model before sending traffic.

**5. Where does `speed: "fast"` go for an agent in Managed Agents?**
On the agent's model object. In the Messages API, the same setting goes on the request itself.

**6. On which platform is `speed` omitted?**
Microsoft Foundry, where the deployment sets the speed. Fast mode has separate model IDs there, each ending in `-fast`: `claude-fable-5-2-fast` for Claude Fable 5.2, `claude-mythos-5-2-fast` for Claude Mythos 5.2 and `claude-opus-5-5-fast` for Claude Opus 5.5. Requests go to a deployment of one of these models.